A teammate sends Aiko a link to pull request 1234 on `github.com` and asks for a careful look by the afternoon. Aiko wants an automated deep pass on the pull request itself, not on whatever branch she has checked out.

Claude Code's ultrareview, a research preview that finds and verifies bugs with a fleet of cloud reviewer agents, can target a pull request on `github.com`. She passes the PR number:

```text
/code-review ultra 1234
```

The command is flexible about the format. It also accepts `#1234`, `PR 1234` and a pasted PR URL, so she could paste her teammate's link directly. The URL form has one condition: it must point to the repository in her current directory. If Aiko is working in a different project's folder, she moves to the matching repository before using the link.